A greeting-card service has two tricks for shaping verses. It ends the conversation with a half-written assistant turn, "Roses are", so the model continues from there, and it adjusts `temperature` for variety. Ported to Claude Fable 5.2, the requests fail.

Writing the start of the assistant message is called prefilling. On Claude Fable 5.2 and Claude Mythos 5.2 it returns a 400 error, as it does on Claude Fable 5.1. The replacement is an instruction in the system prompt, for example:

```text
Reply with the verse only, and begin it with the words "Roses are".
```

The sampling parameters should go as well. Requests to these models should omit `temperature`, `top_p`, and `top_k`, again matching Claude Fable 5.1, because some values of them return a 400 error. The developer removes the partial assistant turn and all three parameters.